**`gateway_api_format: anthropic` and the models endpoint**

With `gateway_api_format: anthropic`, an LLM gateway that serves the Claude for M365 Office add-ins (Claude for Excel, PowerPoint, Word, and Outlook) must also answer this request:

```
GET /v1/models
```

If that call fails, sign-in stops with an error. The requirement is one of the things to verify when troubleshooting a 404 Not found error on a gateway connection.